"Can we make invitations die after two days?" asked the team lead at a film-festival ticketing startup. Volunteers who help with development come and go quickly, and she disliked seeing unanswered invitations to the company's Claude Console organization sit around.

The timer can't be changed. An organization invite on Claude Platform expires after 21 days, and the expiration period isn't configurable, so neither two days nor two months is an option.

She can still clear invitations early. Organization invites are among the resources that the Admin API manages, the Admin API being the programmatic way to handle members, workspaces, invites, and API keys. Anthropic's recommended practice is to delete pending invites that are no longer needed, so her team can remove an unanswered invite on day two. Any invite left pending lapses when its 21 days run out.